Cached messages that start missing partway through a Claude conversation can be traced to a changed thinking budget. An application that sends 1,024 tokens on one turn and 16,000 on the next causes exactly this miss. The remedy is to choose one value and hold it for the entire conversation. The setting involved is `budget_tokens`, used by extended thinking, the deprecated Messages API feature for earlier models.